A QA tester once filed a bug on a chat app where a conversation looked one way while the reply was arriving and another way when reopened the next day. She asks how the assistant-ui quickstart for Claude Managed Agents, in Anthropic's claude-quickstarts repository, avoids that mismatch.

One file joins the backend to the interface: `lib/managed-agents/reducer.ts`. It is a pure function that folds a session's event log, the record of everything that happened in a conversation, into assistant-ui's message model, an array of type `ThreadMessageLike[]`. The same function runs over stored history and over the live stream. Because both paths go through that single reducer, the README says an old chat and a running one can never render differently. There is no second rendering path for history that could drift from the live one.